**`ANTHROPIC_DEFAULT_OPUS_MODEL`, `ANTHROPIC_DEFAULT_SONNET_MODEL` and `ANTHROPIC_DEFAULT_HAIKU_MODEL` on Microsoft Foundry**

These three environment variables pin Claude Code's models on Microsoft Foundry. Each one takes the name of the Foundry deployment for the matching model family, and you set one for each model you deployed. The value is the deployment name. In this Bash or Zsh example the deployments happen to be named after their model IDs:

```bash
export ANTHROPIC_DEFAULT_OPUS_MODEL='claude-opus-4-8'
export ANTHROPIC_DEFAULT_SONNET_MODEL='claude-sonnet-5'
export ANTHROPIC_DEFAULT_HAIKU_MODEL='claude-haiku-4-5'
```